The Monk MCP server, which serves the Monk Finance Platform, provides tools for querying and interacting with a user's data, according to its Claude marketplace listing. The listing says that configurability and permissions are enforced by security roles. It also states that the server maintains control through three kinds of features: authentication, authorization and risk mitigation.